**Q: Can you walk me through the steps `/matter-update` follows in the claude-for-legal litigation-legal plugin?**

The `matter-update` skill, part of the litigation-legal plugin in anthropics/claude-for-legal, lays out this sequence for Claude:

1. Confirm that the matter's slug, its identifier, exists in the `matters/` folder and in `_log.yaml`, the matter log.
2. Prompt for the event type, the date (today by default), a summary and any log field updates, such as a risk change, status change, next deadline shift or materiality reclassification.
3. Append a dated entry to `matters/[slug]/history.md`.
4. Update `_log.yaml` by setting `last_updated` to today and applying any field changes.
5. Confirm.

The `matters/` folder sits under `~/.claude/plugins/config/claude-for-legal/litigation-legal/`.